**The second message in a conversation**

After a first exchange, a user sends a follow-up to the same Claude Managed Agents session, created with async tools. The history now holds the idle event that closed the first turn, and a replaying client would take it as the end of the second. Its stop rule can't tell them apart: termination, or any idle whose reason isn't `requires_action`, finishes a turn. The Python fix is to record the old idles as handled while the follow-up is still unsent, listing them with the filter `types=["session.status_idle"]`.

```python
for event in client.beta.sessions.events.list(session.id, types=["session.status_idle"]):
    seen.add(event.id)  # handled IDs are skipped on replay
```